**Need everything that has happened in a Managed Agents session from the start. Stream or something else?**

Use the list endpoint, `GET /v1/sessions/{id}/events`, which returns the session's event history as a paginated list. The Server-Sent Events stream at `GET /v1/sessions/{id}/events/stream` won't serve this purpose, because Claude Managed Agents sends only live events on it, from the moment you connect onward. The Python SDK call is:

```python
history = client.beta.sessions.events.list(session_id=session_id)
```

If you want both the past and what comes next, open the stream first, fetch the history second, and dedupe by event ID. The stream-only live preview events `event_start` and `event_delta` won't be in the list, since they are never persisted.